**Seeing when a skill gained a version**

Each time a skill gains a new version, the Claude API's `GET /v1/compliance/activities` endpoint has an activity type to report it. The record states the new version's number in `skill_version` and carries a `scope` of "personal", "organization" or "unspecified". It may also name the skill through `skill_id` and `skill_name` and include `owner_user_id`, though all three are optional. The type is `claude_skill_version_created`, except for skills that work as plugins, whose new versions appear as `claude_plugin_version_created`.